Suppose a Java application has run a custom tool for a Claude Managed Agents session and needs to report "All 42 tests passed." The output travels as an event sent with `client.beta().sessions().events().send`, which takes the session ID and an `EventSendParams`. The event inside it is built with `BetaManagedAgentsUserCustomToolResultEventParams`:

```java
client.beta().sessions().events().send(session.id(), EventSendParams.builder()
    .addEvent(BetaManagedAgentsUserCustomToolResultEventParams.builder()
        .customToolUseId("sevt_abc123") // id of the agent.custom_tool_use event
        .addTextContent("All 42 tests passed.")
        .build())
    .build());
```

Import the two params classes from the Anthropic Java SDK package `com.anthropic.models.beta.sessions.events`. A call whose `evaluated_permission` is `deny` gets no such result.